**Design note: traceability from Benchling records to a Study Report in Claude**

Traceability means that a statement in a summary can be followed back to the raw experimental data behind it. When Claude compares preclinical studies through the Benchling connector, which links it to a Benchling workspace, several features serve this goal.

*Real entry IDs.* An instruction to "link all my notebook entries" makes Claude run a query against Benchling's database. What it brings back are the actual IDs of the entries, presented as links that can be clicked. Regulatory compliance and internal validation both depend on that unbroken path to source data.

*A route to full context.* A summary shows less than the record it describes. Claude therefore gives notebook URLs in a form like `benchling.com/entry/bfi_ZWJIMRJbt`. Opening one lets a reviewer examine the experiment's original protocols, its attachments, its results and its visualizations.

*A structure with room for references.* A comparison can list key notebook entries as one of its parts, placed after the shared elements of the studies and before the conclusion. The earlier parts are an overview of each study (study ID, duration, animal model, principal investigator), a table of key differences, and an explanation of how the studies diverge. In a comparison of studies ST042 and ST043, the list identified EXP25000829 as an IND application report and EXP24000468 as an HPLC analytical protocol.

*Review, then report.* Regulatory documentation comes as a follow-up once the user has looked over the comparison. A prompt for that step reads:

```
From these results, generate a Study Report that I can include in my regulatory submission.
```